**`agentProgressSummaries` timing**

`agentProgressSummaries`, the option for subagent progress summaries in the Claude Agent SDK for TypeScript, changed its timing in version 0.3.318. While the subagent is waiting for a response on a likely-cold prompt cache, a summary can wait up to 5 minutes. Should the subagent end before the summary goes out, the summary is not sent.